**FSIG and the Authorization IG**

The Financial Services Interest Group (FSIG) in the Model Context Protocol (MCP) community leaves authorization protocol mechanics out of its scope. OAuth flows, scopes, client registration and token handling belong to the Authorization IG (Interest Group). The two groups remain related, because identity and access control for sensitive financial data sit at the boundary between them.